**Timeline: Enterprise Frontier Safeguards from announcement to public beta**

Enterprise Frontier Safeguards (EFS) is built by Anthropic for business customers. Anthropic says that it provides state-of-the-art detection of sophisticated misuse while staying compatible with zero data retention (ZDR), under which neither Anthropic nor any cloud provider retains an enterprise's data.

**September, announcement.** Anthropic announced EFS.

**September, threat intelligence report.** Anthropic's report for that month described an operation against roughly fifty organizations. An AI agent divided the attack among many other agents working in parallel and kept harvested credentials between sessions, which let the attackers easily resume their campaign. In Anthropic's account, the individual requests would have looked like separate, more benign tasks. The company later cited this case when explaining EFS.

**After the announcement, further development.** Anthropic kept developing EFS with over 100 customers. That group included a quarter of the Fortune 100 and many companies in industries with strict rules on data visibility, such as healthcare, financial services and law.

**Private beta.** Bridgewater, Salesforce and Stripe were among the enterprises that evaluated EFS at this stage.

**Public beta.** Anthropic then opened EFS in public beta on four platforms: the Claude Platform, Claude Platform on AWS, Amazon Bedrock and Claude on Google Cloud. For use through Amazon Bedrock or Claude on Google Cloud (Google Managed), the cloud provider is the operator, and the end-to-end data flow remains within that cloud's boundary.

**Still pending at the public beta launch.** Anthropic said that support for EFS in Microsoft Foundry was coming soon.